`CLAUDE_ENV_FILE` holds the path to a shell script. Claude Code runs the script's contents before each Bash command, in the same shell process, so whatever the file exports is visible to the command that follows. Use it to persist virtualenv or conda activation across commands. In Claude Code v2.1.296 or later, PowerShell commands receive the file's variables too, though only under certain conditions.

```bash
export CLAUDE_ENV_FILE="/home/you/claude-env.sh"
claude
```